**The wait call's input has `timeout_seconds`, and I set `max_wait_seconds`. Which one wins?**

The smaller number. In Anthropic's async tool loop tutorial for the Claude Messages API, the wait tool is declared with `"max_wait_seconds": MAX_WAIT_SECONDS`, which is 600. That value caps how long the loop holds a wait call unanswered, and an integer `timeout_seconds` can lower it:

```python
limit = 0
if all(call.name == "wait" for call in calls):
    limit = MAX_WAIT_SECONDS
    for call in calls:
        timeout = call.input.get("timeout_seconds")
        if isinstance(timeout, int):
            limit = min(limit, timeout)
```

A timeout of 45 gives a limit of 45 seconds, and 900 gives 600. This Python code ignores a missing or non-integer value. If any call in the response isn't `wait`, the limit stays 0 and no hold happens.